# Timeline of an initialization session

A session with the Clinical Trial Initialization Skill, the first stage of the clinical-trial-protocol skill in Anthropic's `anthropics/healthcare` GitHub repository, follows a fixed order.

**Opening: information is collected.** Claude is directed to gather the essential facts about the intervention, which is either a device or a drug.

**Step 2.5: a template is offered.** The user may drag and drop a protocol template in .md format into the chat or type 'skip'. With a skip or no file, the defaults in the `assets/` directory apply. With a file, Claude is to note its path or name, keep a reference for the `user_provided_template` metadata field, and confirm that the template arrived and will be used in protocol generation.

**Step 2.6: gaps are clarified, only if needed.** The skill illustrates this step with three cases. A vague device such as an "AI heart monitor" draws questions on setting (continuous hospital monitoring or home/ambulatory use), on the cardiac conditions detected (arrhythmias, heart failure and ischemia are the examples), and on whether the purpose is initial diagnosis or ongoing monitoring of known conditions. A "cancer immunotherapy" of unclear phase draws questions on the planned phase (1/2/3), on first-in-human status versus prior safety data, and on cancer type and line of therapy. An unclear comparator draws a question on placebo, standard of care or active control, and another on whether existing treatments should be considered.

**Next: an identifier is created.** The intervention receives a unique identifier for file management.

**Then: metadata is written.** The collected details go into a JSON waypoint file, the record that subsequent steps use.

**Close: readiness is confirmed.** The stage ends by confirming that protocol development can begin.